A contractor finishes her engagement at a web agency on Friday. The operations manager realizes that the whole team reaches the company's model proxy with one shared token, so removing her access means replacing the token for everyone. The usage report also lumps all developers together.

The fix is a standard step in rolling out an LLM gateway for Claude Code: issue each developer their own gateway credential. An LLM gateway is the service between Claude Code and the model provider. It keeps the provider key server-side, and a gateway credential is what a developer holds instead.

Individual credentials solve both problems. Usage is attributed to the developer who made the requests, and offboarding revokes just one credential while the rest of the team keeps working. The manager distributes the credentials and the base URL through a managed settings file and the agency's secrets tooling.